**A calendar view of Claude Startups sessions and events**

Claude Startups, Anthropic's program for early-stage founders, lists activities that run on different schedules.

**Every other week: Applied AI sessions.** These are live group sessions for members, run in a webinar format. Each session covers a topic and includes an AMA (an ask-me-anything segment) with Anthropic's Applied AI team. Members receive a link to register in two places: by email and in the Claude Startups portal.

**October 6–8, 2026: Claude Founder House San Francisco.** The program page listed this event for those dates, during SF Tech Week. Anthropic described it as "built for the next generation of great AI companies." The announced activities were coworking with the Anthropic team, a number of talks and workshops, and a Founder Salon to close out the week.

**Other events hosted by Anthropic.** Founder House belongs to the group of events that Anthropic's team hosts. Founder Days, Builder Days, and hackathons are in the same group.

**Events organized by the community.** Meetups and demo nights are put together by founders building with Claude.

**Online, including on demand.** A third kind of event can be followed from anywhere. It covers livestreams, AMAs, and on-demand sessions that founders can watch on their own time.